Two outages are running at once, and a product manager's colleagues keep dropping into the incident channel to ask how things stand. She wants updates to arrive without flooding the channel.

Anthropic's On-Call Kit keeps status on-demand by default and offers an opt-in status routine called the weather routine. In the kit's fictional web-shop example, "what's the state of things" questions spiked when two incidents overlapped, so the team opted in on 2026-07-06.

Two files in `examples/run1-webshop` show how it ran. The filled `ONCALL.md` records the cadence targets. `weather-week.md` shows a week of the routine's cycle log: six posts, dozens of silent cycles, and a reason given for every skip. The manager can read that log to see how rarely the routine posted and why it stayed quiet.